After moving to a company laptop, Devon notices that his personal Claude Code skill now asks for approval on tools it used to run silently. Its frontmatter still has `allowed-tools`, the field that pre-approves listed tools, and it also declares `hooks`.

Company policy may be the cause. When an organization's managed settings list `hooks` in `strictPluginOnlyCustomization`, a personal or project skill whose frontmatter declares `hooks` loses its `allowed-tools` pre-approval. Certain skills are exempt and keep it.

Devon can check by typing `/status` in a Claude Code session. If the output shows `Enterprise managed settings`, he should ask his administrator whether `strictPluginOnlyCustomization` lists `hooks`. A yes would explain the new prompts, unless his skill is among the exempt ones.